Counsel for a regional bank has finished looking into three allegations against a branch manager. The evidence supports one, fails to support another, and leaves the third unresolved. He needs a compact way to show the results and the level of proof applied.

The Conclusions section of the memo template in the internal-investigation skill, from the employment-legal plugin in Anthropic's claude-for-legal repository, is a table with one row per issue:

```markdown
| Issue | Finding | Basis |
|---|---|---|
| [Issue 1] | Sustained / Not Sustained / Inconclusive | [One sentence] |
```

Each issue receives one of the three findings and a one-sentence basis. Below the table, the template states the standard: "Findings are based on a preponderance of the evidence standard." The plugin's outputs are drafts, and a lawyer reviews, verifies and decides.